The Ex Parte connector for Claude, built for U.S. patent-litigation research, lets users open original documents through Ex Parte links and review existing analytical reports alongside the filings. Its role with reports is limited to reading. The Claude marketplace listing states: "The connector reads existing reports; it does not generate new reports or automatically update court dockets."